A law firm or in-house team that wants Claude to fit its own way of practicing can customize it, Anthropic says, because the two underlying tools are built on open protocols. One of those tools, the MCP connector, pulls matter-specific documents, communications and records into Claude. The other, the practice-area plugin, bundles the tasks lawyers perform most frequently. Connectors, plugins and that customizability are the three building blocks Anthropic lists in its article "Claude for the legal industry."